An NPI record retrieved through Claude's NPI Registry connector is not proof of a license. CMS warns that issuing a National Provider Identifier (NPI) does not ensure or validate that a provider is licensed or credentialed. The license numbers and states that appear on a record are what the provider reported. Anyone who needs to know that a license is active should check with the state licensing board.